A lawyer working through a vendor contract, a colleague asking a quick question in a channel, and someone who needs a marked-up draft all want different things from one review. Three formats cover these cases: a complete memo, which is what comes out unless something else is called for, a short summary sized for Slack, and a redline document that is generated on request only. These formats are defined in vendor-agreement-review, a skill of the commercial-legal plugin in Anthropic's claude-for-legal repository.